The Taktile connector for Claude names its tools in a regular pattern: a prefix for the tool's area, a double underscore, then the action. Prefixes on its Claude marketplace listing include `agents__`, `ai__`, `audit__` and `case_management__`. Two examples show the form:

```
agents__list_agents
case_management__get_case
```

In the first name the area is `agents` and the action is `list_agents`; in the second the area is `case_management` and the action is `get_case`.